Everything looked fine when a driving school's developer tried his lesson-scheduling instructions on Opus with two sample prompts. Now three partner schools want a copy, and he doesn't know which Claude model each will run.

What he built is an Agent Skill, and the pre-sharing checklist asks for more than one model and two prompts. It has four testing items:

- At least three evaluations are created.
- The Skill is tested with Haiku, Sonnet and Opus.
- It is tested with real usage scenarios.
- Team feedback is incorporated, if applicable.

He writes a third evaluation around an instructor calling in sick, then runs the whole set on Haiku and Sonnet as well as Opus. Actual booking requests from the front desk supply the real scenarios. Because two colleagues already use the Skill, the feedback item applies, and he folds in their comments before sending it out.